Users who can see their own screen share in a Windows app built on the Zoom Video SDK are seeing the result of not filtering self, as the Zoom plugin's video-sdk skill describes it. An app should not subscribe to the share that the local user is sending. To avoid doing so, its `onUserShareStatusChanged` handler exits early, before subscribing, whenever the sharing user `pUser` is the session's local user, which this check detects:

```cpp
pUser == session->getMyself()
```